**`$.telemetry.log` and `$.telemetry.mark` in Claude Code**

`$.telemetry.log` and `$.telemetry.mark` are the two calls served by Claude Code's `telemetry` mod.

```ts
$.telemetry.log({ event, props })
$.telemetry.mark({ feature, kind, reason?, props? })
```

The first queues one event as one first-party row named `tengu_plugin_<event>`. The second marks one use of a feature in the way the CLI's own feature events do, producing `tengu_feature_<kind>` with a `feature_name` and the mark's properties beside it. Each call resolves as soon as its row has been queued.